Did the new prompt make the stargazing Q&A app chattier? Its developer, who builds on Claude, keeps scrolling back to the first run to compare figures in her head.

The status table used in an eval hill-climb, the loop of changing a Claude app and rerunning a fixed eval, does that comparison in the cell itself. Round 0 is the baseline and the reference point. In the example table it scores 0.62 on test and 0.60 on train, with 19.8 s/turn, 480 output tokens, 3.1 tool calls and $2.60 per run.

Later rounds show out toks, tool calls and `$/run` with a ratio to those values. Example round 1 reads `492 (1.0×)` for output tokens, `4.2 (1.4×)` for tool calls and `$2.97 (1.1×)` per run: output length held steady while tool use rose. Example round 2 shows `310 (0.6×)` output tokens.